While writing an agent for a real estate listings site, a developer starts adding a special branch to spot web searches that have not run yet, plus code to merge the two halves of Claude's turn into one message.

Both are unnecessary with the Claude Messages API. A server tool such as web search can wait while client tools (tools that your code runs) go first. A loop doesn't need to detect this if it does three things for every `tool_use` response: it adds the response's `content` unchanged as an `assistant` message, it replies with only `tool_result` blocks, one per client `tool_use` block, and it sends the same `tools`.

On later requests, keep three separate messages in `messages`, in this order: the first response, your `tool_result` message, and the next response. Requests that enable Resumable Messages (beta) follow that feature's steps for `tool_use` instead.